**EFS roles at a glance**

Three groups share the work for Enterprise Frontier Safeguards (EFS, beta) on Claude Platform on AWS:

- **Cloud admin:** runs a setup file from the Claude Console. The file creates the Amazon S3 bucket and a key and gives Anthropic access.
- **Organization Admin:** works in the Claude Console to connect the bucket, turn on EFS for each workspace, and attach any key.
- **Reviewers:** review Safety Cases.